Reusing the same tool definitions turn after turn is a case for prompt caching in the Claude API. The cached span starts at the first tool and ends at the breakpoint, so the breakpoint belongs on whichever tool is listed last in the `tools` array. If that last tool is `get_time`, its JSON object gains a `cache_control` field next to `name`, `description` and `input_schema`:

```json
{
  "name": "get_time",
  "description": "Get the current time in a given time zone",
  "input_schema": {
    "type": "object",
    "properties": { "timezone": { "type": "string" } },
    "required": ["timezone"]
  },
  "cache_control": { "type": "ephemeral" }
}
```